**How the probe treats an MCP `authorization_token`**

An MCP server's `authorization_token` travels inside the Claude API request body, so it ends up in captured requests. When `drop_block_probe.py` replays those captures to test preserved thinking on a model such as Claude Fable 5.1, it sends the token just as the harness originally did. The reason is that the connector's tools form part of what the check compares against each `thinking` block's `signature`. Record with a token scoped to testing, then rotate it afterwards.